`Bundles.Plugins`, a beta resource under `client.Beta.Organization.ClaudeTag` in the Anthropic Go SDK, lists just two methods. `Get` sends GET and `Update` sends POST, and both address `/v1/organizations/claude_tag/bundles/{bundle_id}/plugins`. Each one takes a context, the Claude Tag bundle's ID as a string and its own params struct, and each returns `*anthropic.BetaClaudeTagBundlePlugins` along with an error.

```go
client.Beta.Organization.ClaudeTag.Bundles.Plugins.Get(ctx context.Context, bundleID string, query anthropic.BetaOrganizationClaudeTagBundlePluginGetParams) (*anthropic.BetaClaudeTagBundlePlugins, error)
client.Beta.Organization.ClaudeTag.Bundles.Plugins.Update(ctx context.Context, bundleID string, params anthropic.BetaOrganizationClaudeTagBundlePluginUpdateParams) (*anthropic.BetaClaudeTagBundlePlugins, error)
```